Tendai builds a meditation app on his own in the evenings. It earns money from both ads and subscriptions, and after shipping an Android update he has several questions at once: how many people are using it, what the ads brought in, how subscriptions look, and whether it is crashing more often.

The Seametric Mobile Analytics plugin, listed in the Claude marketplace, lets him ask Claude about each of these. According to its listing, users and revenue are covered through Firebase/GA4, ad earnings through AdMob, subscriptions through RevenueCat, and crash rates through Google Play. Tendai's four questions line up with those four services, so he can ask Claude about AdMob ad earnings and then about Google Play crash rates. The plugin is read-only: Seametric never changes apps or store listings, so fixing a crash remains his own job.